**Sorting out errors after the server connects**

Yasmin handles support for a volunteer coding club. Members send her screenshots in which the tool list appears correctly but something fails afterwards, and she wants a short answer for each message. They all run the TypeScript client from the Model Context Protocol (MCP) tutorial "Build an MCP client", a chatbot that lets Claude use an MCP server's tools.

- `Tool execution failed`: verify that the environment variables the tool requires are set.
- `No ANTHROPIC_API_KEY found`: check the `.env` file and the environment variables. The client itself suggests `export ANTHROPIC_API_KEY=your-api-key-here`.
- `TypeError`: make sure the tool arguments use the correct types.
- `BadRequestError`: make sure there are enough credits to access the Anthropic API.

Two of these involve environment variables but different ones: the first concerns what the tool needs, the second the key for reaching Claude.